**Why would anyone pay a higher rate for an agent that does the same job?** *Honest question from someone new to Claude agents.*

Two models rarely take the same path to the finish. A Claude model with a higher sticker price may complete the job in fewer turns, and when it does, total API spend can come out lower than with the model that looked cheaper on the price list. The useful unit is cost per completed task rather than cost per token. That also means cost cannot be read apart from quality: a comparison has to ask whether each model finished the job well and what finishing cost. The higher-priced model does not always win, so measure both on your own workload.